**Bash: no tool-specific cache behavior**

The bash tool has no special interaction with prompt caching on the Claude API, since it is a standard client tool. A request that includes bash is cached under the usual scheme. The `cache_control` marker goes on the last tool in the `tools` array, which caches every tool definition up to and including that one. The general invalidation rules still hold: modifying tool definitions invalidates the tools, system and messages caches, while changing `tool_choice` or `disable_parallel_tool_use` invalidates the messages cache.